Project access is an extra requirement for some legacy artifacts in Claude. On Team and Enterprise plans, a legacy artifact (one made in a chat) is shared with "Share & copy link" and opens for signed-in users in your organization. When the artifact was made in a project, each viewer also needs access to that project. Signing in with a Team or Enterprise account isn't sufficient by itself in that case.